An operator who looks after both a Docker Compose host and a Helm cluster for a Claude Enterprise MCP tunnel can't reuse one command line to see how each tunnel client reaches Anthropic. Both the wrapper and the config file location change. In the host's deployment directory, the line is:

```bash
docker compose exec tunnel-client /tunnel-client doctor --config /etc/tunnel-client/config.yaml
```

In the cluster, the file sits under an extra `config` directory with a longer name, and `<pod>` stands for a pod's name:

```bash
kubectl -n mcp-tunnel exec <pod> -c tunnel-client -- \
  /tunnel-client doctor --config /etc/tunnel-client/config/tunnel-client-config.yaml
```

Each line ends up running the client's `doctor` command.